**What's in the result when a Claude Code subagent finishes? I'm using `totalTokens` in my Python Agent SDK app as the token count for the entire run.**

Don't use it that way: `totalTokens`, like `usage`, comes from the subagent's final API request only, not the whole run.

The `Agent` tool's output with `status: "completed"`, read from `UserMessage.tool_use_result`, identifies the run with `agentId`, `agentType` and `prompt`. The result itself is in `content`, a list of text blocks that may have `citations`. `resolvedModel` (Claude Code v2.1.174 or later) is the model the subagent started on; `modelsUsed` (v2.1.212 or later) is set only after a mid-run swap. You also get `totalDurationMs`, `totalToolUseCount` (SubagentHandback calls aren't counted) and `toolStats`, with counters like `readCount`, `searchCount`, `bashCount`, `editFileCount`, `linesAdded` and `linesRemoved`.